While debugging a noisy logger, Adaeze switched off the `audit-logger` plugin she had loaded from a folder on her machine. Soon afterwards her own deployment plugin stopped loading too, with an error ending `is disabled — enable it or remove the dependency` and mentioning `audit-logger@inline`, a marketplace she has never heard of.

This is how Claude Code treats a dependency loaded with `--plugin-dir`. Her deployment plugin lists `audit-logger` as a dependency, and she never installed it from its marketplace, so the local copy is the only thing satisfying that entry. Once that copy is disabled, Claude Code disables the dependent plugin at the next plugin load.

An identifier of the form `<name>@inline` refers to the `--plugin-dir` copy. As the message says, she can enable that copy again or remove the dependency from her plugin.